A car wash franchise sets up a booking agent for each new location using `client.Beta.Agents.New()` in Go. Someone wrapped the call in a loop that repeats on any error. After an afternoon of flaky connections, one location had two identical agents.

An error from a create method doesn't prove that nothing was created. If the Claude API returned a server error, or the connection dropped or timed out after the request was sent, the API might have created the resource anyway. That is why the Anthropic Go SDK returns such errors without retrying for some create methods, this `Beta` method among them. It retries only a 429 Too Many Requests response or a failure to connect, where the request was never processed.

The franchise should remove the blanket loop. On any of these uncertain failures, the code first checks whether the agent exists and calls the method again only if it doesn't.